An internal auditor at a physical therapy chain, Helen, wants to know which wording an administrator saw and agreed to before widening the company's HIPAA setup to cloud features. The administrator kept no screenshot.

The Compliance API records the version of that text. When the unified HIPAA configuration is enabled, which extends the HIPAA configuration to unified Claude, Claude Code cloud sessions and other cloud features, `GET /v1/compliance/activities` lists an `org_hipaa_full_configuration_enabled` activity. Its optional `acknowledgement_version_label` field holds the version label of the acknowledgement text the administrator was shown and agreed to at that moment.

```
GET /v1/compliance/activities?activity_types[]=org_hipaa_full_configuration_enabled
```

The field does not always appear. It is absent when Anthropic enabled the configuration, a case the same activity marks with a `reason` of `"enabled_by_anthropic"`.